If all your C# code has for a picture is a link, that link can go straight into a Claude API request as the image's location. Put the address in the `Url` property of a `UrlImageSource`, and use that as the `Source` of an `ImageBlockParam`. A question about the picture can follow as a text block in the same list.

```csharp
Content = new List<ContentBlockParam>
{
    new ImageBlockParam { Source = new UrlImageSource { Url = "https://example.com/diagram.jpg" } },
    new TextBlockParam { Text = "Describe this diagram." },
},
```